Rosa is an IT consultant who administers Claude Console organizations for two clients. She is about to run a script that creates workspaces and sends invitations, and she can't remember which client her saved login belongs to.

An admin credential for the Admin API is bound to one organization, and every call made with it reads or writes that organization. The first call should therefore confirm the target. In the Anthropic Python SDK (`anthropic>=1.1.0`), `client.beta.organization.retrieve()` calls `GET /v1/organizations/me` and returns the organization's name and id:

```python
import anthropic

client = anthropic.Anthropic(profile="admin")
org = client.beta.organization.retrieve()
print(f"Connected to {org.name} ({org.id})")
```

Rosa reads the printed name before going further. If it shows the other client, she stops, because invitations send real emails and new workspaces would land in the wrong organization.